Omar runs a weather-data server and keeps a home-made table that remembers, for each open connection, which protocol version the caller speaks and what it supports. After every reconnect the table goes stale, and he wonders where that information is supposed to come from.

In the Model Context Protocol (MCP), revision 2026-07-28, it comes from each request. All protocol metadata travels in the message body, and every request carries its protocol version and client capabilities in these fields:

```
_meta.io.modelcontextprotocol/*
```

For clients on this revision, Omar's server reads the version and capabilities from the `_meta.io.modelcontextprotocol/*` fields of the request it is handling, and the table is unnecessary. This holds on stdio and Streamable HTTP alike. Earlier revisions worked differently: they established a connection-scoped session with an `initialize` handshake.